**Instructions above and below the working folder**

A platform engineer named Wen runs a Claude Agent SDK agent from `monorepo/services/`. There are written instructions at the repository top and more inside `services/billing/`. She wants to know which of them the agent has when it begins work.

The timing depends on direction. With `"project"` in `settingSources` (`setting_sources` in Python), the SDK treats `CLAUDE.md` files, the markdown files holding project instructions, relative to `cwd`, the working directory:

- Files in directories above `cwd` load at session start.
- Files in subdirectories of `cwd` load on demand.

For Wen, `monorepo/CLAUDE.md` is a parent-directory file, so it is in context from the beginning. `services/billing/CLAUDE.md` is a child-directory file, so it loads on demand instead of at startup. Guidance that the agent needs from its first step should go in `services/CLAUDE.md` or higher. Both kinds of file require the `"project"` source.